Picture a Claude Platform team that has used one workspace for months and now wants to use its own Azure Key Vault key. The data in that workspace would stay under Anthropic's key, which is why a freshly created workspace is preferred. Whichever one the team picks, it must retain data. These are the workspace conditions for customer-managed encryption keys (CMEK).